**I just got my first cash forecast out of the Small Business plugin and it was really handy. Am I right that it's meant to suggest repeating it on a schedule, but not keep pestering me about it?**

That's right. Anthropic's cash-flow-snapshot skill, part of the Small Business plugin, instructs Claude to offer monthly scheduling once, and to do it after a forecast the business owner found useful. The suggestion is the same forecast, run a few days before month end, because that is when it is most useful. The skill gives this wording for the offer:

```
Want this monthly, a few days before month end? That's when it's most useful,
and it's the same forecast you just got.
```